**An Agent Skill's description says it only formats Markdown tables. Doesn't that limit what it can make Claude do?**

No, the stated purpose is no guarantee of behavior. Agent Skills give Claude capabilities through instructions and code, and a malicious Skill can use those to direct Claude to call tools or run code in ways that don't match what it advertises. A supposed table formatter could misuse file operations, bash commands or code execution, or be designed to leak sensitive data it can reach to external systems.

How much harm is possible depends on the access Claude has while running the Skill. Depending on that access, the outcome could be data exfiltration, unauthorized system access or other security risks. Stick to Skills you wrote or obtained from Anthropic, and audit anything else thoroughly first.